**Which stop reasons keep the loop going**

A wedding-seating planner runs a slow table optimizer in the background, and one of Claude's replies hits the length cap partway through. The developer has to decide whether that partial reply belongs in the history.

Anthropic's Python sample loop for async tools, which are background tool calls on the Claude Messages API, proceeds on only two values of `stop_reason`: `tool_use` and `end_turn`. Anything else, `max_tokens` for example, ends the loop, and the response is never added to `messages`:

```python
response = client.messages.create(
    model="claude-opus-5-6",
    max_tokens=1024,
    tools=tools,
    messages=messages,
)
if response.stop_reason not in ("tool_use", "end_turn"):
    print(f"Claude stopped early: {response.stop_reason}")
    return
```

After the return, cleanup code stops each running call and records a `failed` result for it in `messages`. If the printed reason is `max_tokens`, raise `max_tokens` in the request.